Marcus, a backend developer, received a new workstation with his Claude Desktop folders already transferred by IT. He planned to read the settings for his coding work off the old machine's screen and retype them, but the app hides the saved values.

In Claude Desktop on third-party (3P), an administrator can move a user by copying their application-data directory and related folders to a new device. After such a copy, the user enters the environment variables for Code sessions again. The app masks saved values, so Marcus has to take them from their original source, wherever he first got them, and not from the app.

His plugins need attention too. He adds any keys, sign-ins, or settings that each plugin needs, and he sets command permissions for plugins on the new device.